**Four jobs the Zoom plugin gives to MCP**

A user may want to search meetings semantically, pull the assets linked to a meeting, fetch recording resources, or turn Markdown into a Zoom Doc. Those four tasks are the ones that the Zoom plugin's `zoom-mcp` skill names under the heading "What Zoom MCP Is Good For" in its meeting-lifecycle example. For each of them the skill points Claude to Zoom MCP. The Zoom plugin sits in the `partner-built` folder of the GitHub repository `anthropics/knowledge-work-plugins` and helps with planning, building and debugging Zoom integrations.